**Decision guide: is "AI Fluency for creative work" the right Claude Academy course for you?**

"AI Fluency for creative work" is a Claude Academy course for creative professionals. Its purpose is to help them develop AI fluency, so that their choices about AI in their practice are intentional and driven by analysis, and so that they protect what makes their work theirs. Four questions settle whether it fits.

**Do you make creative work?** The intended learners are creators, writers, illustrators, designers, musicians, and other makers. They build practical skills for collaborating with AI through the 4D Framework, whose four competencies are Delegation, Description, Discernment, and Diligence.

**Have you taken the foundations course?** This course builds on "AI Fluency: Framework & Foundations" and adapts it for creative settings, where authorship, distinctiveness, and the relationship with an audience raise considerations of their own. The foundational concepts get only light coverage here. If you want a deeper understanding of them, complete "AI Fluency: Framework & Foundations" before you begin.

**Can you spare five hours?** There are 8 lessons, which take 5 hours, and 1 quiz. Completing the quiz earns a completion badge.

**Do you have an AI tool to practice with?** Access to one is recommended for hands-on practice. The examples use Claude.ai, but any AI assistant will work, so a musician or designer who already uses a different assistant can follow along with it.

A novelist who is new to the 4D Framework and wants it in depth should therefore take "AI Fluency: Framework & Foundations" first and this course second. An illustrator who has already finished the foundations course can start "AI Fluency for creative work" directly.